Whether a skill loads can be checked by asking a question containing a trigger phrase from that skill's description. For a skill that the user invokes directly, the check is to run `/plugin-name:skill-name` and vary the arguments. For an agent, the tester sets up a scenario matching the agent's examples. This advice for testing Claude Code plugins comes from the Phase 7 recommendations of the `/plugin-dev:create-plugin` workflow in Anthropic's plugin-dev plugin.